Aisha's employer, a company in Anthropic's partner program, has registered her for a Claude exam. She has also passed the quizzes of a course on academy.claude.com and wonders whether that already counts as the credential her manager means.

These are two separate things. What she earned is a Claude Academy completion badge, which is free and comes from passing a course's quizzes on academy.claude.com. A Claude certification exam belongs to a different program that is paid and proctored. Pearson delivers the exams, and the resulting credential is issued through Credly. Claude Academy does not issue it.

Aisha therefore still has to sit the exam to get the certification. The Pearson/Credly program is open only to companies in Anthropic's partner program, through the partner training site.